**Row 10 of the run1-toml difference report**

Row 10 of the difference report for run1-toml, the first dogfood run of Anthropic's code-migration-kit-with-claude-code, covers a flatten loop in `TomlArraySeparatorEncoder.dump_list` (lines 257-265 of toml 0.10.2's `encoder.py`) that looked like dead code. Translation A, the TypeScript port guided by the kit's rulebook, carried the loop over 1:1. Translation B, a scratch baseline, replaced it with a plain single-pass loop. The verdict was "rulebook right": Python lets a subclass override `dump_value` to return an array, which the loop consumes, and B's removal closed off that behavior.